Diego builds a Model Context Protocol (MCP) server for a recipe site. His workaround for showing a meal planner is to stuff a block of HTML into every tool result and hope the host application renders it.

MCP Apps, the optional MCP extension for interactive interfaces, models this differently. As designed in SEP-1865 (created 2025-11-21), a server's interfaces are UI resources: predeclared resources that use the `ui://` URI scheme. Diego would declare the planner ahead of time under a `ui://` URI and have his tool reference it through metadata.

The proposal gave reasons for predeclaring. Hosts can prefetch templates before a tool runs, presentation stays separate from the data in tool results, which helps caching, and UI resources can be security reviewed. SEP-1865 is a historical record, so Diego should follow the current MCP specification and changelog for exact requirements.